# Troubleshooting: teammates don't show up in Claude Code agent teams

**Applies to:** Claude Code agent teams, an experimental feature in which a lead session coordinates teammate sessions. It is off unless `CLAUDE_CODE_EXPERIMENTAL_AGENT_TEAMS=1` is set in `settings.json` or the environment.

**Symptom:** You asked Claude to spawn teammates and can't see them.

**You may be looking in the wrong place.** In in-process mode, teammates are rows in the agent panel under the prompt input. Select a row with the up and down arrow keys, then press Enter to open that teammate.

**The row may be hidden.** A teammate that vanished after going idle has not been stopped. Idle rows are hidden 30 seconds after the entire panel goes idle, and each comes back on that teammate's next turn. To restore one yourself, send the teammate a message by name. If more than three teammates are idle, the surplus rows fold into one `N idle agents` row, which expands when you press Enter.

**Claude may not have spawned any.** Whether to create teammates is a decision Claude makes from the task. Check that what you asked for was complex enough to warrant a team.

**Split panes may lack a dependency.** If you explicitly asked for split panes, where each teammate has its own pane, tmux has to be installed and on your PATH on macOS, Linux or WSL:

```bash
which tmux
```

With iTerm2, confirm two things: the `it2` CLI is installed, and the Python API is turned on in iTerm2 preferences.